**Q: We received a cease-and-desist letter and have no matter set up for it. The ip-legal plugin won't open one on its own, will it?**

Correct, that call stays with you. If no matter exists and the matter is material, the `/ip-legal:cease-desist` skill in Anthropic's claude-for-legal repository tells Claude to offer this command, pre-populated:

```
/ip-legal:matter-workspace new <slug>
```

Both conditions apply: the offer is tied to there being no existing matter and to the matter being material. The skill lists making the matter-creation call among the things it does not do, and states its role this way: "Surfaces the recommendation; user decides." The offer comes during the handoff step of receive mode, after the triage memo is written.